Searching current Prefect documentation and release notes is one of the things Claude can do with the Prefect plugin from the Claude marketplace, alongside inspecting workflows in Prefect Cloud. Two of the plugin's read-only hosted tools cover this documentation work, and each carries a `docs_` prefix: `docs_get_release_notes` and `docs_search_prefect`.